A sales analyst merges regional reports and finds the result unusable. One country splits into several groups, the revenue column will not sum, and the dates are written in several different styles.

Each symptom matches a definition in the clean-data-xls skill, which Anthropic publishes in the financial-analysis plugin of anthropics/financial-services:

- **Whitespace** issues are leading, trailing or double spaces.
- **Casing** issues are inconsistent casing in categorical columns, as in `usa` / `USA` / `Usa`.
- **Number-as-text** issues are numeric values stored as text, or stray `$`, `,` or `%` characters in number cells.
- **Date** issues are mixed formats in the same column, such as `3/8/26`, `2026-03-08` and `March 8 2026`.

The skill tells Claude to look for all four during its detection step. For the analyst, the split country points to casing or whitespace, and the broken revenue column points to number-as-text.